Two statisticians on Macs compared notes: one saw an update prompt in her browser, while the other's copy had its own window and never asked him to restart. Both were running the standalone Claude Science desktop app, which has since closed (access ended December 16, 2026; January 8, 2027 for Enterprise; Claude Science is now in Claude).

On macOS, installing an update from inside the app can switch it from a browser tab to its own window, and the two modes update differently:

* **Browser tab:** the app checks in the background and shows **Update available** when one is ready. **Restart to update** installs it.
* **Own window:** the app downloads updates by itself and installs them on quit. **Claude Science > Check for App Updates…** in the menu bar checks right away.

His copy had switched modes, so quitting was what installed his updates.